# Troubleshooting: my Claude directory listing still shows old information

Each part of a published Claude directory listing has its own update path. Find the symptom, then apply the matching fix.

**The connector listing shows outdated tool names after a server deploy.**
Deploying to your MCP server is the correct way to add, change, or remove tools. The tool names displayed on the listing, however, count as listing details. Update them through a listing edit, which takes a reviewer's approval.

**The connector's description, categories, or icon are stale.**
Edit these and other listing details in the developer portal at claude.ai/directory/manage. Some edits can be made directly, while others require review.

**The plugin's name or short description has not changed.**
A plugin listing draws both from `plugin.json` and the README of the version that is currently live. Edit those files and publish a new version.

**A new plugin version is live, yet the wording is still not yours.**
An Anthropic reviewer may have edited the name or short description during review. When that has happened to either field, the listing keeps the reviewer's text.

**The connector was renamed, but its URL still carries the old name.**
This is expected. The slug, which is the last part of the listing address, is fixed after publication:

```text
https://claude.ai/directory/connectors/SLUG
```

The dashboard lets you change display names but not the slug. Because the address is permanent, links to it from your own documentation or from a **Connect to Claude** button keep sending users straight to the listing.